**Worked Example: Matching Property Questions to Yardi Matrix Tool Names**

Consider someone who has added the Yardi Matrix plugin to Claude and wants to study one owner's properties. The plugin's Claude marketplace listing says that users can ask straightforward questions about properties, markets and portfolios and receive answers from Yardi Matrix. The steps below pair such questions with the listed capabilities and tool names. The pairings follow the wording of the names, since the listing does not describe each tool.

1. **Orientation.** An opening question might be, "What data is available here?" The plugin's five data and query tools are `get_dataset_summary`, `get_schema_info`, `search_data_types`, `get_query_guidance` and `validate_data_quality`.

2. **Finding properties.** Next comes, "Which properties does this owner hold?" The listing claims search by location, owner or risk profile. The property tools whose names concern searching and identification are `search_by_owner`, `search_properties` and `get_property_ids`.

3. **Looking closer.** With properties in hand, the user could ask about unit mix, demographics or a financial forecast. The remaining three property tools carry those words: `fetch_property_unit_mix`, `fetch_property_demographics` and `fetch_financial_forecast`.

4. **Measuring performance.** A last question might be, "What do rents and occupancy look like?" According to the listing, Yardi Matrix can pull rent trends and occupancy metrics.

Eleven of the plugin's tools appear in this sequence: five data and query tools and six property tools.